An escape room design tool has a home-made alarm that fires when a prompt grows too long. Since the tool began consulting a stronger model on puzzle flow, the alarm goes off on conversations that are clearly short.

The alarm reads top-level `input_tokens`, which is the wrong signal once the advisor tool (Claude Messages API, beta header `advisor-tool-2026-03-01`) is in play. That field is a sum across all iterations of the executor, the model handling the task. Each iteration re-sends the growing conversation, including output from earlier iterations, so the total exceeds any single prompt. A response with executor iterations of 412 and 1348 input tokens reports 1760.

The `usage.iterations` array gives each iteration's own counts: `message` entries for the executor and `advisor_message` entries for the advisor. Cost-tracking logic should be built on that breakdown too.